To keep the Claude button on both the ribbon and the action bar in new Outlook on Windows or Outlook on the web, use the Pin command, which appears after right-clicking Claude under More apps on the ribbon. In these two clients, the Claude for Outlook add-in is otherwise reached from an opened or selected message by choosing Claude under either Apps (action bar) or More apps (ribbon).